**Executor and advisor: the two roles in the advisor tool**

Claude Platform's advisor tool, currently in beta, joins two Claude models on one task. The executor model is the faster, lower-cost one, and it does the work. The advisor model has higher intelligence and supplies strategic guidance when the executor consults it mid-generation. Once consulted, the advisor reads the conversation and writes either a plan or a course correction. Control then goes back to the executor, which continues the task with that advice in hand. Requests need the beta header `advisor-tool-2026-03-01`.